`user-profiles-billing-2026-10-01` is the beta header for Linked billing, the Claude Platform feature that lets a product's customers pay for their Claude usage through their own Claude organization. Linked billing has beta availability on the Claude API. The header isn't needed on every call that the product makes: it is required only on requests that send `billing_policy`.